Despite its name, the `tool_use_id` field of `user.tool_confirmation` in Claude Managed Agents does not take a `toolu_...` ID. It takes `event.id`, the ID of the tool-use event (`agent.tool_use`, `agent.mcp_tool_use` or `agent.custom_tool_use`) that asked for permission, which typically looks like `sevt_...`. TypeScript, beta API:

```ts
await client.beta.sessions.events.send(session.id, {
  events: [{
    type: 'user.tool_confirmation',
    tool_use_id: event.id, // typically sevt_...
    result: 'allow',
  }],
})
```